How does content held in the Claude Files API end up in a local file such as `output.txt`? A TypeScript program requests the file by ID, converts the response's bytes to a `Buffer`, and hands that buffer to the file system. With `fs` imported and `client` as an `Anthropic` instance:

```typescript
const response = await client.files.download("file_011CNha8iCJcU1wXNR6q4V8w");
const content = Buffer.from(await response.arrayBuffer());
await fs.promises.writeFile("output.txt", content);
```

The SDK method at the top is `client.files.download`, called without a beta header on SDK 0.119.0 or later. Amazon Bedrock and Google Vertex AI don't support the Files API.